A physician designing a trial wants to test a new drug in patients who already depend on an established treatment. Taking that treatment away would be wrong, and the protocol needs to say so. The clinical-trial-protocol skill, published by Anthropic in the anthropics/healthcare repository on GitHub, reserves a part of protocol Section 6.6, Concomitant Therapy, for this under the heading Required Standard of Care.

Two items belong there. The first is medications that must be continued, where the protocol specifies the standard of care that cannot be withheld for ethical reasons. The second is background therapy, which applies if the study intervention is added to standard of care. The skill offers sample wording for required medications: "Participants must continue standard of care [specific therapy]". The physician's draft would fill in the established treatment and describe it as background therapy for the new drug.